**`claude agents --json` in Claude Code**

`claude agents --json` is a command option added in version 2.1.145 of Claude Code, Anthropic's agentic coding tool for the terminal. It lists live Claude sessions as JSON so that scripts can read them. The changelog gives tmux-resurrect, status bars and session pickers as example uses.

```bash
claude agents --json
```

Version 2.1.145 also changed the terminal tab title of `claude agents` to show the awaiting-input count, so a window that has been alt-tabbed away from still signals when an agent needs attention.